**`insert_line`: where inserted text goes**

`insert_line` is a parameter of the `insert` command in the Claude Messages API text editor tool (`str_replace_based_edit_tool`). It gives the line number after which the content of `insert_text` is placed, so a value of 5 puts the text after line 5. The value 0 means the beginning of the file. A module docstring is a typical use of 0:

```json
{
  "command": "insert",
  "path": "primes.py",
  "insert_line": 0,
  "insert_text": "\"\"\"Module for working with prime numbers.\"\"\"\n"
}
```